**Fixing hallucinations when Claude looks at images**

When Claude reports something that a picture does not contain, such as one more object than is really there, the prompt is a place to make a correction. The Claude Cookbook's vision best-practices notebook, published May 8, 2024 and configured for `claude-opus-5-5`, says that traditional prompt engineering techniques carry over to multimodal input and can fix hallucination issues. The technique that it names as an example is describing Claude as an expert at the task, known as role assignment.